A Slack Enterprise Grid groups several workspaces under one company. In the Claude Tag API (beta, Claude Enterprise organizations only), the Grid isn't a resource and has no ID. It does affect ownership: as long as your organization has an active connection to a Grid, it also owns each workspace in that Grid that no other organization has connected. After such a workspace is set up, meaning Claude Tag holds a settings record for it, the API handles it like any other workspace.